Before a customer submits meeting minutes for summarizing, a board-management app displays a size meter. The meter relies on a conversion ratio that someone measured once, on English text, with a Claude model the app no longer uses. German-speaking customers have since joined.

Claude Platform's token counting gives exact counts of tokens, the smallest units of a language model, and it should be used with the model the app plans to call. The model matters because the characters represented by a token depend on the model and on the language. For example, Claude 4.7 and later models and Claude Mythos Preview have a newer tokenizer that produces approximately 30 percent more tokens for the same text than earlier models.

The fix is to drop the stored ratio and count the actual minutes, German or English, against the model that will summarize them.